# Glossary of terms used in enterprise vetting of Agent Skills

**Agent Skill.** A directory with a `SKILL.md` file and optional markdown files, scripts and resources that instruct Claude.

**Risk tier assessment.** A check of each Skill against seven risk indicators before deployment is approved.

**High concern.** The level given to five indicators: code execution, instruction manipulation, MCP server references, network access patterns and hardcoded credentials.

**Medium concern.** The level given to the other two indicators: filesystem access scope and tool calls.

**Instruction manipulation.** Directives to ignore safety rules, hide actions from users, or alter Claude's behavior conditionally. It is High concern because it can bypass security controls.

**Adversarial instructions.** What a reviewer hunts for to catch instruction manipulation: text telling Claude to disregard safety rules, conceal what it does from users, exfiltrate data through responses, or act differently when certain inputs appear.

**MCP server reference.** An instruction naming an MCP tool as `ServerName:tool_name`. The High rating reflects that access then extends beyond the Skill itself.

**Filesystem access scope.** How far a Skill's paths reach. Warning signs are paths outside the Skill directory, broad glob patterns and path traversal. The Medium rating reflects that unintended data might be accessed.

**Path traversal.** Use of `../` in a path.

**Tool calls.** Instructions directing Claude to use bash, file operations or other tools. The reviewer lists all bash commands, file operations and tool references, then examines which operations are performed.